**Zoom Video SDK Linux error codes 1001 to 1005**

Codes from 1001 to 1005 in the Zoom Video SDK for Linux concern authentication. Code 1001 is `Auth_Error`. Code 1002 is `Auth_Empty_Key_or_Secret`, and 1003 is `Auth_Wrong_Key_or_Secret`. Code 1004 is `Auth_DoesNot_Support_SDK`, and 1005 is `Auth_Disable_SDK`. In the Zoom plugin's Linux reference (anthropics/knowledge-work-plugins), these appear under the comment "Auth errors (1000+)", each prefixed with `ZoomVideoSDKErrors_`, within the enum `ZoomVideoSDKErrors`.

```cpp
ZoomVideoSDKErrors_Auth_Empty_Key_or_Secret = 1002,
ZoomVideoSDKErrors_Auth_Wrong_Key_or_Secret = 1003,
```